**Editing a Skill draft for stray synonyms**

A draft for a form-handling Agent Skill on Claude Platform might call the same thing a "field", then a "box", an "element" and a "control". It might also drift among "API endpoint", "URL", "API route" and "path", or among "extract", "pull", "get" and "retrieve". Such mixing is bad practice. The fix is to settle on one word for each idea, for example "field", "API endpoint" and "extract", and apply it everywhere, which makes the text easier for Claude to parse and follow. The guideline is named "use consistent terminology".